**`auto_include_builtin_models` with no Opus listed on a Claude apps gateway**

`auto_include_builtin_models` is a `gateway.yaml` setting for the Claude apps gateway. When it is on and the admin-curated `models` block lists no Opus, Claude Code developers can move to newer versions as the administrator upgrades the gateway. Opus 5.6 and Sonnet 5.6 are exceptions: the gateway offers them only after they are listed explicitly in `models`. A separate case is a gateway that offers no Opus whatsoever, where developers start their sessions on Sonnet.